Marcus, a freelance web developer, has a large feature to build and a train to catch in an hour. He wants to hand over the whole job, leave his desk, and still be able to correct course on the way.

Redesigned projects in Claude Code, which Anthropic released in beta on September 17, 2026, are built for that arrangement. Marcus describes what needs to get done. Claude then scopes the request, delegates the work, coordinates parallel threads (separate sessions that each carry out part of the job), reviews the outputs and assembles the finished result. According to Anthropic, the project keeps working after he steps away from his computer. He is not locked out while it runs, because he can steer progress throughout, even from his phone on the train.